`dormant` is the status for a Model Context Protocol (MCP) SEP that has not found a sponsor, meaning a Core Maintainer or Maintainer willing to champion it through review. Under SEP-1850, accepted on 2025-11-28, if six months pass without a sponsor, Core Maintainers may close the SEP's pull request and mark it `dormant`. The rule permits this step without requiring it, and `Dormant` is one of the terminal states.